Organizing large volumes of customer and business data so that it can be retrieved and analyzed is the job of Content Classification in Humach's customer experience platform. Insights on how customers feel and how satisfied they are come from Sentiment Analysis, which studies customer interactions. Tailored knowledge bases for both digital and human agents are built from indexed client-specific content by Custom Language Models, or CLMs. These three functions use Claude in Amazon Bedrock and belong to mAI Pilot.